Dana, a freelance developer, now gets working screens out of AI tools in an afternoon, but clients keep telling her the results feel confusing. She has a short break between calls and wants something focused on that gap.

Lesson 7 of the Claude Academy course "AI Fluency for Builders" fits her problem and her schedule. It is titled "Discernment for user experience" and takes 15 minutes. The lesson covers three things: the user experience (UX) principles that matter most when working with AI, why the instruction "make it look good" produces nothing useful, and how to close the gap between the critique she would give a colleague and a description that AI can execute. It includes a 2-minute video, key takeaways, a hands-on exercise on a clinic app, and reflection questions.